Twice now, Gabriela's coding agent has overwritten the `.env` file that holds her local database settings. She wants such edits refused by her code, with a reason attached.

A `PreToolUse` hook in the Claude Agent SDK, a callback that runs before a tool call, can block it. The callback returns a `hookSpecificOutput` object with three fields: `hookEventName` copied from the input's `hook_event_name`, `permissionDecision` set to `"deny"`, and a `permissionDecisionReason`. In Python:

```python
async def protect_env_files(input_data, tool_use_id, context):
    file_path = input_data["tool_input"].get("file_path", "")
    if file_path.split("/")[-1].lower() == ".env":
        return {
            "hookSpecificOutput": {
                "hookEventName": input_data["hook_event_name"],
                "permissionDecision": "deny",
                "permissionDecisionReason": "Cannot modify .env files",
            }
        }
    return {}
```

Registered with a `"Write|Edit"` matcher, it covers only the Write and Edit tools, not Bash. It also misses Windows paths such as `C:\project\.env`, which use backslashes.